Automated rollback with health checks is the recovery capability that Anthropic's guide "Zero Trust for AI agents" assigns to its Enterprise tier, the level that most organizations with significant deployments should target. Automated deployment verifies agent health, rolls back automatically when health checks fail, and maintains deployment history that enables rapid reversion. According to the guide, this removes human reaction time from the equation and catches compromised or failing agents before operators even notice.